**Q: What's the reference for how Claude's model names work? I keep seeing the words "alias" and "pinned snapshot" and would rather not guess at them.**

Read "Model IDs and versioning" in the Claude Platform docs, at https://platform.claude.com/docs/en/about-claude/models/model-ids-and-versions. It describes how aliases and pinned snapshots of Claude models work, and it covers model IDs themselves on the same page, so all three concepts are explained together.

A model ID is the string that identifies a model on a platform, and it can vary by platform. Claude Sonnet 5, for instance, is `claude-sonnet-5` on the Claude API, `anthropic.claude-sonnet-5` on Amazon Bedrock, and `global.anthropic.claude-sonnet-5` on Amazon Bedrock (bedrock-runtime).